A flashcard app for language learners currently reaches Claude through Google Cloud. Its lead developer may move to Anthropic's own API or to AWS next year, and he wonders whether a design where one agent farms out deck reviews to many other agents would tie him to one provider.

That design is dynamic workflows, the Claude Managed Agents feature that lets an agent write a program to run many agents and combine their results. Three platforms list identical support for it:

| Platform | API | Status | Models |
| --- | --- | --- | --- |
| Claude API | Managed Agents | Beta | All models |
| Claude Platform on AWS | Managed Agents | Beta | All models |
| Claude Models on Google Cloud (Anthropic managed) | Managed Agents | Beta | All models |

A move among these three changes neither the feature's status nor its model coverage. The required beta header is `managed-agents-2026-04-01`.